The `cold-start-interview` skill of the Commercial Counsel plugin (`commercial-legal`, in Anthropic's anthropics/claude-for-legal) asks which side the playbook, the team's set of contract positions, should be calibrated for. Sales-side means the company is the vendor, usually on its own paper. Purchasing-side means it is the customer, usually on the vendor's paper. A user can also pick both. The choice changes risk appetite, standard and fallback terms, approval thresholds, liability caps and indemnity direction. According to the skill, the review skills check a contract only against the matching side's playbook and never apply one side's position to the other side's contract.